Eight focus modes are available when Claude searches the web through one particular marketplace plugin. A search can run in coding, academic, news, shopping or social mode, in geo or location mode, or in general mode. The skill that offers these modes is Web Expert, which handles one-off fetches, real-time lookups and live research inside the Nimble plugin, a web data toolkit in the Claude marketplace.